A wine shop's pairing assistant answers from the staff's tasting notes, with references turned off because the chat window never displayed them. The owner now wants it to look up current vintage news online too, so the developer plans to add Claude's web search tool.

That addition changes a requirement in the Messages API. The tasting notes are sent as `search_result` blocks, which pair the shop's own text with a source and a title. When the web search tool is enabled in the same request, citations must be enabled on all of those blocks. They are disabled by default, so each block needs the setting written out:

```json
{
  "type": "search_result",
  "source": "https://shop.example.com/notes/rioja-reserva",
  "title": "Rioja Reserva Tasting Note",
  "content": [{ "type": "text", "text": "Pairs well with roast lamb." }],
  "citations": { "enabled": true }
}
```

Leaving even one note without it breaks the rule. Requests without web search may still disable citations, provided every search result does so.